On her first day with a new team, data analyst Hye-jin ticks three add-ons from a list in Claude Code and confirms. The menu closes, and instead of a success message she finds a short report of failures. She can't tell whether anything was installed.

She was using the `/plugin` menu, the interactive panel inside a Claude Code session where you pick plugins from marketplaces, the catalogs Claude Code installs plugins from. The report takes one of two forms:

```text
Couldn't install: <plugin> (<reason>)
Failed to install: <plugin> (<reason>)
```

Either wording is the summary shown when the menu closes after none of the selected plugins installed. So all three of Hye-jin's choices failed. The useful part is in the parentheses: the fix is to resolve whatever the reason names. Some reasons are shortened to their first line, and the summary says so when that happens.